**Who gets asked to trust remote configuration**

Gareth serves Claude Desktop settings to an engineering firm from a bootstrap server, the remote configuration address given in `bootstrapUrl`. After an update, contractors whose address came from outside device management were asked to confirm trust, while employees on managed laptops were asked nothing. His old trust setting seemed to have no influence on either group.

That setting had been retired. Claude Desktop v2.37337.1 (2026-10-13) made `trustBootstrapLocalExec` an unrecognized key, with no deprecation notice, and `trustBootstrapDelivery` replaced it. Until the new key was set, a `bootstrapUrl` set by device management was trusted without asking each user, and any other `bootstrapUrl` asked each user. On Windows, only machine policy counted as device management for this purpose.

Gareth removes the former key from his managed configuration and sets `trustBootstrapDelivery` in its place.